# Questions and answers: what Claude Code's `diff` mod runs, reads and records

The `diff` mod is the Claude Code plugin behind `/diff`, a pane of the session's uncommitted changes. A mod's hooks are functions `($, e, next)`, and the answers below name the calls this mod makes on `$`.

**Which programs does it run?**
Only git. The mod's use of `$.process.run` is limited to git and is read-only. Its other version-control calls are `$.vcs.detect` and `$.vcs.diff`. At `session.start` it asks `vcs.detect` for the git root its directory is under, and it runs no git at that point.

**What does it do with the file system?**
Its file-system calls are `fs.list`, `fs.read` and `fs.stat`.

**Does it use settings or the store?**
It uses both. It calls `settings.read` for settings, and `store.get` and `store.set` for the store.

**For which tools does it call `tool.check`?**
It calls `$.tool.check` for `Read`, `Grep` and `Glob`. Separately, `$.state.get` gives it the added folders, in the engine's `rules`.

**Does it record analytics, and does it depend on them?**
It makes two telemetry calls, `$.telemetry.log` and `$.telemetry.mark`. The `$.telemetry` noun is the telemetry plugin's, and the `diff` mod works without it: where the noun is absent, the rows are dropped and nothing else changes. The telemetry mod, for its part, sends nothing wherever Claude Code's analytics are off.